**Meeting minutes: CMEK for our Claude Enterprise rollout**

*Present:* IT lead, cloud team representative, Claude Enterprise Primary Owner.

**1. What is proposed.** The IT lead described customer-managed encryption keys (CMEK), in which we create a key in our own cloud and Anthropic encrypts certain data at rest with it. Asked whether the rollout depends on it, she said no, because CMEK is optional.

**2. Getting it enabled.** An organization has to be eligible, and turning the feature on goes through the Anthropic account team. *Action:* the IT lead will contact our account team.

**3. Where the key would live.** The cloud team runs mostly on Azure and wondered whether an AWS account would be needed. It would not. Claude Enterprise accepts a key held in Azure Key Vault, Google Cloud KMS, or AWS KMS, and Claude Platform offers the same three options. *Decision:* Azure Key Vault.

**4. Who performs the setup.** On Claude Enterprise, the setup is limited to people with the Owner or Primary Owner role. The cloud representative has neither role, so he will create the key and the Primary Owner will carry out the Claude side.

**5. Effect on users.** The cloud representative offered notes from the developers' Claude Platform evaluation. The group declined to reuse them, since coverage is specific to the product. What our key would encrypt, what would stay under Anthropic's key, and which features would turn off or change all have to be checked for Claude Enterprise itself. *Action:* the Primary Owner will review this before any key is attached.